**Should I design my own "connect your Claude account" button, or is there a standard one? We're adding the feature where our customers pay for their own Claude usage.**

There is a specified one. The feature you describe is Linked billing, part of Claude Platform OAuth: a customer links their Claude organization to your app, and that organization pays for the usage at its own rates. For this flow, Anthropic documents a "Link your Claude organization" button, covering its HTML, CSS, colors and logo:

https://platform.claude.com/docs/en/manage-claude/oauth-apps/buttons#linked-billing

The approval itself happens outside your product, on Anthropic's page at `auth.claude.com`. There, someone with the Admin or Billing role selects the organization to link and can set a monthly spend cap for your app.

Linked billing is in beta on the Claude API, so endpoints, parameters and behavior can change.